# Troubleshooting: `betas` stops working on Models methods

**Applies to:** Claude API SDKs upgraded to API version `2026-10-21`.

**Cause.** The `betas` argument sends beta headers with a request. The non-beta Models methods no longer take it (C# and Go spelled it `Betas`, and Java used `.addBeta()`). The same methods under `client.beta.models` still do. Each language shows the problem differently.

**Python: `TypeError`.** Both `client.models.retrieve()` and `client.models.list()` fail when given `betas`, and a type checker marks the call as well. The `betas` key is also missing from `anthropic.types.ModelListParams`.

```python
page = client.beta.models.list(betas=[beta])
```

**TypeScript: the property is missing from the types.** Neither `Anthropic.ModelListParams` nor `Anthropic.ModelRetrieveParams` declares `betas` any more.

```typescript
const page = await client.beta.models.list({ betas: [beta] });
```

**PHP: `Error: Unknown named parameter $betas`.** This is thrown by `$client->models->retrieve()` and `$client->models->list()`. Calls that pass arguments by position need attention too, because `workspaceID` and `requestOptions` each sit one place earlier in both methods.

```php
$page = $client->beta->models->list(betas: [$beta]);
```

**Ruby: no error, but no header.** Passing `betas:` to `client.models.retrieve` or `client.models.list` does not raise. The request simply goes out without `anthropic-beta` being set from it, so search for these calls instead of waiting for an exception.

```ruby
page = client.beta.models.list(betas: [beta])
```

**Other languages.** The beta entry point is `client.Beta.Models` in C# and Go, and `client.beta().models()` in Java.